Changing an existing service account workspace member in the Claude API is done by sending POST to the path of that specific service account:

```
POST /v1/organizations/workspaces/{workspace_id}/service_accounts/{service_account_id}
```

The credential must be an OAuth access token scoped to `org:admin`, obtained from `ant auth login --scope org:admin` or a workload identity federation rule, since Admin API keys are not accepted. This beta organization API operation is Update Service Account Workspace Member.